**The asana-api skill's rule for attachment file names**

The asana-api skill in Anthropic's claude-tag-plugins repository sets a rule for uploads to Asana's `POST /attachments`: send the file on stdin under a plain name you typed. It forbids `file=@NAME` and also forbids putting the original name in `filename=`, because curl reads `,`, `;` and `"` in a name as more files and options. When someone else named the file, the path is first placed in `$f` using `find DIR -type f`, which skips symlinks, and the content is redirected in:

```
-F "file=@-;filename=report.pdf;type=application/pdf" < "$f"
```